**Q: The Aiera plugin has just one watchlist tool, correct?**

It has two. The Aiera plugin in the Claude marketplace lists `get_available_watchlists` and `get_watchlist_constituents` as its watchlist tools. Their naming follows the same pattern as the plugin's two index tools, `get_available_indexes` and `get_index_constituents`. No other tool among the 18 on the listing has "watchlist" in its name. The plugin as a whole provides access to Aiera's financial data APIs, including live events, filings and company publications.